**Decision Guide: Setting Up Claude for Finance Work**

These choices follow the practice and advice that Alice Fong, of Anthropic's corporate finance and strategy team, published in May 2026.

**If you are undecided about Claude,** start simple. Fong suggests asking it to read a document and summarize it, then pushing further from there.

**If you are choosing a first workflow,** pick one that recurs. She finds Claude most valuable on repeating work such as board cycles and monthly reviews, where consistency compounds and project memory gets richer with every pass.

**If the task is writing or synthesizing information in a document or deck,** Fong uses Claude Cowork. **If the task is editing the financial model,** she uses Claude for Excel, which lets her edit with Claude directly in the model. She runs the two in parallel.

**If you don't know which Claude surface fits,** her advice is to ask Claude.

**If you write for more than one audience,** keep separate Claude Cowork projects. Fong has one for Anthropic's monthly financial review and one for the board deck, because tone and conventions differ between them and so does each project's memory.

**If the reasoning behind a decision is buried in a long cross-functional thread,** have Claude extract the conclusion and the reasoning for use in later board cycles. Fong attributes Claude Cowork's usefulness to shared context: it sees her documents, local files, email and Slack, with Google Workspace and Slack connectors drawing on docs, email and Slack. Documents that matter go into project memory.

**If you are wondering how much tooling to assemble,** she says an elaborate stack isn't required. Her own consists almost entirely of Claude Cowork projects, Claude for Excel and the Google Suite Connector.